**Q:** I've used Claude Code for ages with an API key in my shell. Since IT set up Claude for Government, it exits before I can sign in: `Administrator policy requires a Cloud gateway sign-in on this machine`. What now?

**A:** A credential from your earlier use is the likely cause. It can be `ANTHROPIC_API_KEY` or `ANTHROPIC_AUTH_TOKEN` in the environment, an `apiKeyHelper` entry in your user settings, or a saved Claude Console key. Remove the variable or the `apiKeyHelper` entry, or sign out in a terminal, then start Claude Code again:

```bash
claude auth logout
claude
```

Sign in through the **Cloud gateway** screen, which connects you to your agency's Claude for Government sign-in. Claude Code is in early access in Claude for Government.